**Sum where a mean belonged**

*I've maintained eval harnesses for years and always lifted the final score from the manifest. Why does `/claude-api hillclimb` treat that as risky for a Claude app?*

A manifest's aggregate field is one step removed from the data, and that step can be wrong. If the code adds per-case scores where it should average them, or makes a similar aggregation mixup, you get a spectacular phantom result. It looks exactly like a breakthrough until someone checks it by hand. The workflow therefore has you take the per-instance values in `results.jsonl`, the raw per-case results, and recompute the number you intend to report yourself. That recomputation is among the checks that must pass before round 1 of the hill-climb.